Only the fallback path of a ski resort's trail report writer is broken. Normal calls to `claude-opus-4-6` succeed, but whenever the app retries with an older Claude model kept as a backup, the Claude API answers with a 400 error. Both paths share one request template, which recently gained a field choosing where the model runs.

That field is `inference_geo`, the Messages API parameter that selects `"us"` or `"global"` for model inference. Support begins with Claude 4.6 and covers later models. Models from before Claude 4.6 don't support it, and a request that includes it on such a model is rejected with a 400 instead of running.

Two fixes are open. The developer can drop `inference_geo` from the template when the older model is used, or replace the backup with a supported model such as `claude-sonnet-4-6` or `claude-haiku-5-5`.